The founder of a three-person company uses Claude for a script in the morning, a market analysis at noon, and a customer newsletter in the evening. He has been checking all three the same way and suspects that one method can't fit them all.

Anthropic's Education Report "How people check Claude's work," based on interviews with 129 Claude Academy participants, found that the external source of truth people checked against depended on the task. Code usually involved tests. Research and analysis leaned on cross-checks against sources and on second opinions. Writing leaned on domain knowledge and a careful read by a peer for fit.

Applied to his day, that means running tests on the script, comparing the analysis with its sources and getting a second opinion, and asking a teammate to read the newsletter for fit.